**I pay for Max as an individual, and I assumed that any paid plan came with the Claude Code usage dashboard. Where is it hiding?**

You haven't overlooked anything. Claude Code usage analytics are not available to individual Pro, Max or Ultra plans at this time, so a personal paid subscription doesn't include them.

The feature monitors how an organization uses Claude Code, and three groups can reach it. On Team plans, those are Owners and Primary Owners. On Enterprise plans, they are Owners, Primary Owners and Admins, with a Chat + Claude Code seat required for usage-based plans or a Premium seat for seat-based plans. In the Claude Console, the Admin, Billing and Developer roles have access.